Confirming that interviews were preceded by Upjohn warnings, and documented, is how the HR checklist for harassment, discrimination and retaliation matters describes its final entry. The financial misconduct, executive misconduct and whistleblower checklists close on the same subject, worded simply as "Upjohn warning documentation". All four sources checklist templates therefore share this ending in the internal-investigation skill, which Anthropic publishes within the employment-legal plugin of its claude-for-legal repository.